**Finding setup instructions for a specific identity provider**

*I'm scoping keyless Claude API access for several teams. Which identity providers have a written walkthrough, and how much does one cover?*

Workload Identity Federation lets a workload exchange a JWT signed by your own identity provider for a short-lived Anthropic access token. It has eight provider guides: AWS, GitHub Actions, Google Cloud, Idira Secure Workload Access, Kubernetes, Microsoft Entra ID, Okta and SPIFFE.

All of them answer the same three questions. The first is where the JWT comes from on that platform. The second is what the JWT's claims look like. The third is what to register with Anthropic: the issuer configuration, which identifies the provider, and the rule configuration, which says which tokens may act as a service account.